**Incident review: a restored conversation that waited on a dead job**

*What happened.* A worker running a Claude API tool loop with async tool calls was restarted during a deploy. Job 58, a database migration check, died with it. The next morning the user reopened the conversation, and Claude waited for the job.

*Cause.* The saved `messages` ended with a progress update for the call, with status `running`. The API does not require async calls to end, so the request went through, and nothing told Claude that no result would ever arrive.

*Fix.* On shutdown, any call whose real outcome can no longer be sent now gets a `failed` result. Its `content` has three parts in order: what identifies the work, any unsent output, and a fixed closing sentence.

```json
{
  "type": "tool_result",
  "tool_use_id": "toolu_01",
  "content": "Job 58: 14 of 20 tables checked so far. This tool call was stopped before it finished. Its outcome is unknown.",
  "status": "failed"
}
```

Placement needed care. No response from Claude followed the update, so the `failed` result replaces it; a second result must not be added. The update's line about 14 tables is copied into the new block, since it would be lost otherwise. Had Claude already responded to the update, the `failed` result would simply be added.

*Follow-ups.*

- The result is only a notice to Claude. Jobs that outlive the worker have to be stopped by our own code.
- Conversations held on a message thread can't be fixed in place, because a later request can't alter an earlier message. For those, we edit our own copy and replay the conversation in a new thread.